Asking a question, getting an answer and then doing the work yourself is the chatbot pattern, and Anthropic claims that most of an organization still uses AI this way. By Anthropic's account, this holds even though AI has spent two years on every board agenda and the company's engineers are power users. The observation opens "Deploying Claude across your organization," Anthropic's guide to deploying Claude Cowork.